**Which fields should my database table have for the chat list?**

*Designing a schema for Compliance API List chats results from our Claude Enterprise org before I write the importer.*

Each entry in the `data` array carries these fields: `id` (in the form `claude_chat_...`), `name`, `created_at`, `updated_at`, `deleted_at`, `href`, `model`, `organization_uuid`, `project_id`, `user` and `tags`. The `user` value is an object with `id` and `email_address`. Allow nulls for `deleted_at` and `project_id`, since both can come back as `null`.

Alongside `data`, the top level of the response has `has_more`, `first_id` and `last_id`, which drive pagination. Don't plan a message column for this table's import, because List chats returns metadata only. Message content comes from a separate Get chat messages call per chat.